Several Claude Code shortcuts adjust the model and how it works. `Option+P` on macOS, or `Alt+P` on Windows and Linux, switches models without clearing the prompt. `Option+O` or `Alt+O` toggles fast mode. `Option+T` or `Alt+T` toggles extended thinking, though thinking stays on for models such as Opus 5.5. `Shift+Up` and `Shift+Down` move to the next higher or lower effort level for the current session, and so does `Ctrl+X` followed by `=` or `-`.